**Can I stop plugin updates in Claude Desktop 3P Code sessions while keeping app updates, telemetry and user marketplaces as they are?**

Yes. For local Code sessions in Claude Desktop on third-party (3P), set `DISABLE_AUTOUPDATER` to `1` in the `env` block of Claude Code's managed settings:

```json
{
  "env": {
    "DISABLE_AUTOUPDATER": "1"
  }
}
```

Four cautions apply. If the user also runs Claude Code in a terminal on that device, Claude Code's own updates and plugin updates stop there too. A user's `FORCE_AUTOUPDATE_PLUGINS` overrides it. New managed settings can replace Claude Desktop's policy, sandbox included, so follow the procedure for adding a key to Claude Code managed settings. And if you use the Enterprise Admin Console and let developers sign in from Claude Code, these settings make terminal and VS Code Claude Code ignore your console settings.